**Pull request description: size receipt photos before sending them to Claude**

*What changes.* The receipt-upload service now calls `client.messages.count_tokens` in the Claude Python SDK for each photo prompt. Token counting reports how many input tokens a message holds before Claude receives it.

*Why.* Knowing the size up front serves three purposes that token counting is meant for: staying ahead of rate limits and costs, deciding which model should handle a request, and trimming a prompt to a specific length. Uploads arrive in bursts, so the first purpose matters most here.

*How.* The file is read, base64-encoded and decoded to a UTF-8 string, then placed beside the text block:

```python
import base64
import anthropic

client = anthropic.Anthropic()

with open("receipt.jpg", "rb") as f:
    image_data = base64.standard_b64encode(f.read()).decode("utf-8")

response = client.messages.count_tokens(
    model="claude-opus-5-6",
    messages=[{
        "role": "user",
        "content": [
            {"type": "image", "source": {"type": "base64", "media_type": "image/jpeg", "data": image_data}},
            {"type": "text", "text": "Describe this image"},
        ],
    }],
)
print(response.json())
```

For scale, Anthropic's own JPEG example with this prompt on `claude-opus-5-6` gave `{ "input_tokens": 1028 }`; our receipts will produce their own numbers.

*Notes for reviewers.*

- The base64 step is required. The counting endpoint handles images and PDFs only through a `base64` source. An `image` or `document` block whose source is `url` or `file` passes the Messages API but gets `invalid_request_error` from the counter.
- If we later set `"oversized_image": "error"` on the embedded image block, counting enforces it too. Any image the Messages API would refuse under that setting is refused during the count in the same way, so the count call needs error handling.